**Is the event filter spelled the same way in curl, the CLI and the SDKs?**

*Our Python service narrows a Claude Managed Agents session's history with `types`. I'm now porting that to Go and writing a few shell scripts, and I assumed `types` works everywhere.*

The filter does the same job in each place, but its spelling changes. When you list past events for a session in Claude Managed Agents (beta), use these names:

- Python SDK: `types`
- curl: `types[]`
- CLI: `--type`
- C# and Go SDKs: `Types`

Two of them are easy to get wrong. The curl parameter ends in square brackets, and the CLI flag is singular, with no trailing "s". Your Go port needs the capitalized `Types`. In all cases, the filter returns only the event types you specify, such as `agent.tool_use` and `agent.tool_result`.